**One feature, four services, several teams. Who writes the spec?**

The spec gets a single owner, and every team contributes its own piece beneath it. This is the recommendation in Anthropic's article "The path to an AI-native SDLC" (software development lifecycle) for a change that spans several services and teams. Each team writes a sub-spec, a document that links to the main spec and states what that team is responsible for. Before the build starts, the sub-specs should be compared with one another to find gaps and overlaps.